# Review: blocking Claude from opening sessions in Claude Desktop

**Proposed change** to `~/.claude/settings.json`:

```json
{
  "permissions": {
    "deny": ["mcp__ccd_window__open_session_in"]
  }
}
```

**What the rule targets.** In Claude Desktop v8.23656.0 or later, a user in a local Code tab session can ask Claude to display another local or SSH session in split view, the side-by-side layout. This deny rule stops Claude in local sessions from opening sessions on screen. The rule name and shape are correct.

**Why an approval card may not be enough.** A card asking for approval usually comes first, but two exceptions exist, both tied to the current session's permission mode:

- For a session started from the current one, such as a suggested task, usually no card appears unless the current session is in Plan.
- For any other session, Claude usually opens it with no card when the current session is in Auto or Bypass permissions. Some cases still show one, for example Auto here with Bypass permissions in the other session.

**Opening is more than display.** Work that would resume if you opened the session yourself also resumes when Claude opens it. A turn cut off by quitting Desktop is one example, and it continues under the opened session's permission mode. Someone who works in Auto and wants no such resumption without their own click has a sound reason for this rule.

**Placement.** The rule belongs in `~/.claude/settings.json` or in the organization's managed settings. Check one thing before relying on this edit: if the organization sets `allowManagedPermissionRulesOnly`, ask an administrator to add the rule to managed settings.

**Verdict:** approved, provided that `allowManagedPermissionRulesOnly` is not set.